An organization that has configured its own data retention settings should know that they do not carry over to Claude's add-ins for Excel, PowerPoint, Word, and Outlook. What applies there is deletion of inputs and outputs from Anthropic's backend within 30 days of being received or generated, apart from the cases described in the privacy article "How long do you store my organization's data?". That is the retention rule for the Claude for Microsoft 365 add-ins.